**My machine has no `python3`. I take it the code-modernization plugin's `modernize-review` will fail at the end and I'll lose my answers?**

It won't. After merging your answers into `RULE_REVIEWS.json`, this Claude Code command writes `analysis/$system/RULE_REVIEWS.md` from that file: a short paragraph, then a table `Rule | Verdict | When | Title | Note` sorted by rule number. It then refreshes the report, with `$system` being the system's name:

```
python3 "${CLAUDE_PLUGIN_ROOT}/scripts/build_report.py" $system
```

That refresh is a convenience. If it fails or `python3` is missing, the command tells Claude to say so in one line and carry on.